**Anthropic managed versus Google managed on Google Cloud: surely fast mode coverage is identical?**

They overlap, but the Anthropic managed platform covers more. Fast mode is the premium-priced option for up to 2.5x higher output tokens per second. Through the Messages API, both Claude Models on Google Cloud (Anthropic managed) and Claude Models on Google Cloud (Google managed) list it as available for Claude Fable 5.2, Claude Mythos 5.2 and Claude Opus 5.6.

Two additions belong to the Anthropic managed platform alone. It lists Claude Opus 5.5 for the Messages API, and it lists fast mode in Managed Agents, for Claude Opus 5.6 and Claude Opus 5.5. A workload that moves from Anthropic managed to Google managed keeps the three shared models and loses those two additions.